A product counsel who learned the US rule on children's online privacy several years ago is asked whether its deadlines have shifted. He suspects that his memory, and perhaps his software, reflects an older version.

The Privacy Currency Watch, a reference file in the privacy-legal plugin of Anthropic's claude-for-legal repository, addresses this. Last verified on 2026-05-10, it reports that the 2025 Amendments to COPPA (the Children's Online Privacy Protection Rule, 16 CFR Part 312) carried a compliance deadline of April 22, 2026. It warns that "A plugin that knows pre-2025 COPPA looks competent while being stale." To confirm the current status, the file sends him to the FTC's COPPA page at https://www.ftc.gov/legal-library/browse/rules/childrens-online-privacy-protection-rule-coppa.